Filling in a new federation rule in the Claude Console, DevOps contractor Lorcan reaches the field for the expected audience and has no idea what value GitHub's token will carry when his client's workflow runs.

Under Workload Identity Federation, Claude Code Action fetches a GitHub OIDC token and exchanges it for a short-lived Anthropic access token. By default it requests that GitHub token with this audience:

```
https://api.anthropic.com
```

Lorcan has two simple choices. He can set the federation rule's expected audience to `https://api.anthropic.com`, or he can leave the rule's audience unmatched. In both cases the workflow needs no extra input for the audience.

The action also has an input named `anthropic_oidc_audience`. It is meant only for the case where the federation rule expects a different audience, so Lorcan would use it only if his rule were written that way.